An e-bike manufacturer moves engineers between product squads each quarter. Its roster tool knows who joins which squad, but access to the squad's Claude project area is still granted by hand.

The Admin API on Claude Platform can do it in one call that places an organization member in a workspace and sets the workspace role together. In the Python SDK:

```python
client = anthropic.Anthropic()

member = client.organization.workspaces.members.add(
    "wrkspc_01JwQvzr7rXLA5AGx3HKfFUJ",
    user_id="user_01WxYzAbCdEfGhJkMnPqRsTu",
    workspace_role="workspace_developer",
)

print(f"user_id: {member.user_id}")
print(f"workspace_role: {member.workspace_role}")
```

The workspace ID is the positional argument, and the returned member object has `user_id` and `workspace_role` for the roster tool to record. Admin API credentials are required. To use an access token with the `org:admin` scope, put it in `ANTHROPIC_AUTH_TOKEN` and unset `ANTHROPIC_API_KEY`, since the SDK sends the API key when both are set.